The workflow behind a dynamic workflow run in Claude Managed Agents (beta), written by the agent itself, is reviewed for four things. One is a phase that depends on a list that can be empty. Another is how the prompts it writes for its agents define words like "passed" or "confirmed". A third is any value that one phase returns and no later phase uses or checks. The last is agents meant to judge independently whose prompts don't keep them from each other's files, which matters because a run's threads share the session's container and files.